A developer building a coding assistant runs a test suite that takes several minutes. Failures appear early in the run, and she wants Claude to see them before the last test finishes.

Async tools on the Claude Messages API support this. An application makes a call async by answering it right away with a `tool_result` whose `status` is `"running"` and sending a late result afterward. A late result does not have to be the final one. It can be another running result, which carries output while the work continues. It uses the original call's `tool_use_id`:

```json
{
  "type": "tool_result",
  "tool_use_id": "toolu_01",
  "content": "Job 12: 120 of 228 tests done so far. FAILED test_login",
  "status": "running"
}
```

She adds this block to her next `user` message, keeping a response from Claude between any two results for the same call.